Pushing from Claude Code cloud sessions to an unlinked GitHub organization takes three prerequisites in a Claude Enterprise organization with the unified HIPAA configuration. The GitHub organization has the Claude GitHub App installed with access to every repository that sessions will push to, GitHub is switched on under **Connectors**, and the person creating the link owns that GitHub organization. The link itself is created at **Organization settings > Git providers** (https://claude.ai/admin-settings/source-control). Data sent out through GitHub falls outside the Business Associate Agreement, and pushes to public github.com repositories are refused.